An infrastructure architect at a media firm is drawing up a vendor diagram and needs to know two things: what the Claude offering on Google's cloud is called, and which company actually runs it. Anthropic's page for its November 17, 2026 webinar with Google Cloud answers both. It says the full Claude Platform is now on Google Cloud, under the name "Claude Models on Google Cloud (Anthropic managed)." The words in parentheses describe the arrangement: Anthropic operates the platform. On the diagram, then, the operator box is labeled Anthropic, while the account, the Google Cloud IAM credentials that the team uses and the invoice all belong on the Google Cloud side.